**Sprints, comments and boards compared in the Canopy build plan**

The Canopy build plan, a specification for a project management app in Anthropic's archived riv2025-long-horizon-coding-agent-demo repository, does not shape every Zod schema alike. Projects, issues and sprints share a pattern: a Create schema lists the inputs, the Update schema is `CreateXSchema.partial()` (extended with more fields for issues and sprints), and the full entity is `CreateXSchema.extend({ id, ... }).merge(TimestampFields)`. The merge contributes `createdAt` and `updatedAt` as `z.string().datetime()`. Sprints, comments and boards show three degrees of adherence.

| Entity | Create schema | Update schema | Full schema |
|---|---|---|---|
| Sprint | Yes | Derived with `.partial().extend()` | Extends Create |
| Comment | Yes | None in `comment.ts` | Extends Create |
| Board | None | Written out as its own object | Standalone object |

A sprint follows the pattern fully. Creation needs a `projectId` and a name of 1 to 100 characters, with `goal`, `startDate` and `endDate` optional. `SprintSchema` then adds `status` (default 'future'), `velocity` (default 0) and an optional `completedAt`.

A comment uses the Create and entity parts. `CreateCommentSchema` demands a UUID `issueId` and a non-empty `body`, and `CommentSchema` adds `id`, `authorId`, `isEdited` (default false) and the timestamps.

A board departs furthest. `BoardSchema` has a `name` defaulting to 'Board', `columns`, an optional `filterQuery` and `swimlaneBy`, which defaults to 'none'. Each column, per `BoardColumnSchema`, has an `id`, `name`, `statusCategory`, `sortOrder`, an optional `color` and an optional non-negative integer `wipLimit`. Updates use a separately written object:

```typescript
export const UpdateBoardSchema = z.object({
  name: z.string().optional(),
  columns: z.array(BoardColumnSchema).optional(),
  filterQuery: z.string().optional(),
  swimlaneBy: z.enum(['none', 'assignee', 'epic', 'priority']).optional(),
});
```